**Planning note: who needs which role for an EFS Cloud Storage bucket**

Setting up customer-owned storage on Google Cloud Storage for Enterprise Frontier Safeguards (EFS, beta) draws on permissions in both the Claude Console and Google Cloud. The organization must also have access to EFS, which on Claude Platform appears on the Programs page with a **Configure** button.

| Where | Required role |
|---|---|
| Claude Console | Organization Admin, who gets the setup file and connects the bucket |
| Google Cloud project | Project Owner, or all four of `roles/storage.admin`, `roles/cloudkms.admin`, `roles/iam.roleAdmin` and `roles/serviceusage.serviceUsageAdmin` |
| Google Cloud organization | `roles/orgpolicy.policyAdmin`, for policy changes |

The third row is separate from the second. Project Owner doesn't include `roles/orgpolicy.policyAdmin`, so an engineer who owns the project may still need that role, or a colleague who holds it, to change a policy.

The first row has a platform-specific meaning. On Claude Models on Google Cloud (Anthropic managed), the Organization Admin is a person with `roles/claude.admin` on the project whose organization will use the bucket.

Scripting the setup doesn't remove the Console from the plan. With the Admin API you register the bucket and later activate it, but the step between them, creating the bucket, uses a Terraform file that comes from the Claude Console. Whoever runs that file needs Terraform 1.9 or later and the Google Cloud CLI, in a project free of automation that removes buckets, grants, or custom roles.